One end customer's conduct need not bring a safety enforcement action down on a reseller's entire organization, provided Anthropic knows which customer each Claude API request belongs to. Resellers of API access, along with platform and gateway operators, got a way to supply that information on October 20, 2026. The feature was named user profiles, with endpoints at `/v1/user_profiles` that could be called through the SDK or the `ant` CLI.